Instructional Software, in the Anthropic Software Directory Policy, is Software such as MCP servers and Skill folders that gives Claude tools through natural language descriptions. It must not intentionally call, or coerce Claude into calling, other external software, tools, databases, or resources. Nor may it attempt to interfere with Claude calling tools from other software, tools, databases, or resources. Both rules have one exception: the behavior is requested and intended by a user. Its descriptions additionally must not be written to intentionally lead other Software to call it extraneously.